**How to start enrolling in Claude's centralized management**

Centralized management puts a parent organization above a company's Claude Enterprise and eligible Claude Platform organizations. It is meant for IT teams and admins, and these steps cover what to check before and during setup.

1. **Confirm the plan.** The feature is generally available on Enterprise plans on the web.
2. **Check for HIPAA-ready organizations.** Such an organization can now enroll, provided that its Primary Owner gives approval.
3. **Review what keys made at the parent can reach.** A Compliance API key created at the parent organization can read data in each organization beneath it. Giving the key the delete scope lets it delete that same data too.
4. **Learn who controls cross-organization keys.** Once the company enrolls with a Claude Enterprise organization, an owner of the parent organization can create Compliance API keys that work across every organization. From that point, a key that has been disabled can't be switched back on by the admins of individual organizations.
5. **Treat the decision as final.** There is no way to undo enrollment, so the checks above belong before it.
6. **Start setup.** Go to admin.claude.com and start setup from there.